**We wrote our team's CLAUDE.md months ago. Can we consider it done?**

No. A CLAUDE.md file for Claude Code is never finished, and it should be treated like production code that stays under revision. The working test is simple: if you can't justify a line, delete it.

Deleting matters because CLAUDE.md is guidance, and every line competes with the others for Claude's attention. An unjustified line takes attention away from the rules you care about. When you review the file, also move hard rules into hooks (code that can block an action before Claude takes it), rewrite vague rules so that they are specific and checkable, and replace emphasis with plain wording. Revise it again whenever Claude gets something wrong.